**Q: I'd love a concrete example of a Claude skill that a product manager relies on every day. What do the people at HubSpot use?**

Sejal Parikh, Staff Product Manager at HubSpot, named a daily reflection skill as the one Parikh would never give up. A skill is a reusable setup for a repeatable task, and this one pulls from six tools: Gmail, Calendar, Fellow, Slack, Google Docs and Linear. From those it produces a short end-of-day (EOD) recap, with the top follow-ups already drafted in Parikh's voice. Parikh described it in Anthropic's Q&A with HubSpot leaders, when asked what advice to give another team thinking about getting started with Claude Cowork.